The `.with_streaming_response` property of the Anthropic Python SDK, used to stream an HTTP response body yourself, works only inside a context manager. That requirement ensures the response is reliably closed. The synchronous client takes a `with` statement and the async client takes `async with`. Response headers are readable within the block.

```python
from anthropic import Anthropic

client = Anthropic()

with client.messages.with_streaming_response.create(
    max_tokens=1024,
    messages=[{"role": "user", "content": "Hello, Claude"}],
    model="claude-opus-5-6",
) as response:
    print(response.headers.get("request-id"))
```